**`CLAUDE_CODE_RETRY_WATCHDOG_USAGE_LIMIT_RECHECK_MS`**

`CLAUDE_CODE_RETRY_WATCHDOG_USAGE_LIMIT_RECHECK_MS` sets the minimum interval in milliseconds between Claude Code's checks of whether a usage limit was already lifted. The checks happen while a request waits for that limit to reset with the retry watchdog, `CLAUDE_CODE_RETRY_WATCHDOG`, set. A check that finds the limit lifted sends the request at once. The value must be plain digits from `60000` to `10800000`; when it is unset or out of range, no checks are made. It requires Claude Code v2.1.305 or later.

```bash
export CLAUDE_CODE_RETRY_WATCHDOG=1
export CLAUDE_CODE_RETRY_WATCHDOG_USAGE_LIMIT_RECHECK_MS=300000
```